**Migration memo: moving a pruning harness to a Claude model that runs the preserved-thinking check**

Our coding agent calls the Claude API in phases, and at the end of each phase the client collapses large tool results into one-line extracts. The target model runs the preserved-thinking check, which compares the conversation as sent. Anthropic's Preserved thinking page says which models do. The harness needs four changes.

**Stop pruning as we do today.** Collapsing old results rewrites earlier turns, and on this kind of model that invalidates every later thinking block. There is no workaround. Tool results and images must be cut to size before the first request that includes them, and later clearing moves to server-side context editing or compaction.

**Limit client-side reductions to two patterns.** One is a compaction that replays nothing earlier and sends a single summary message. The other is a prune followed by dropping every later thinking block, which is valid but discards that reasoning.

**Move the log-scanning step to a subagent.** The step is self-contained and bulky, so a nested loop can absorb the logs and hand back one line, optionally on a cheaper model. We accept that it starts a fresh prefix with no cache shared with the parent. The debugging step stays in the main loop, because the deciding model needs those intermediate results to judge well.

**Freeze `system` and `tools` for sessions in flight.** Editing either one mid-conversation restarts the prompt cache and, on models that run the check, leaves invalid thinking blocks in the history. Edits go to new conversations only. Rarely used tools are declared up front with `defer_loading`, the form that stays valid.